**Did the hook run, and did it block?**

For an organization that delivers Claude Code hooks from the Enterprise Admin Console, the answer comes from three counts in its OpenTelemetry collector: `num_success`, `num_blocking` and `num_non_blocking_error`. Cast them from text to numbers, keep only records whose `hook_event` is the one the hook uses, and sum each count separately per `host.name`. The tool involved appears with the event in `hook_name`, such as `PreToolUse:Write`. All of these attributes belong to the `claude_code.hook_execution_complete` event, whose counts aren't broken out by individual hook.